For a parking-garage support bot, the main service uses the Python SDK while a shell script runs smoke tests over raw HTTP. The developer needs both to switch on remote tool access plus a second pre-release capability, and isn't sure where the names go in each.

The MCP connector (beta) lets the Claude Messages API reach remote Model Context Protocol servers, and a beta name enables it. Over HTTP, the name is the value of the `anthropic-beta` header. Names for other beta features share that header, separated by commas:

```
anthropic-beta: mcp-client-2026-09-15,inline-tools-2026-09-15
```

In Python, the name is an item in the `betas` list passed to `client.beta.messages.create`:

```python
betas=["mcp-client-2026-09-15"]
```

Both clients should name exactly one `mcp-client` version that the platform accepts. Combining `mcp-client-2026-11-21` with another `mcp-client` name returns a 400 error.